**Some mornings I'm not sure whether the air is good enough for a run. Which part of the Tomorrow.io Weather MCP App in Claude would help me decide?**

The Air Quality Index (AQI) widget is the one aimed at that decision. In the Tomorrow.io Weather MCP App, it shows current air quality alongside weather, so both appear in a single widget. The app's Claude marketplace listing describes it as "ideal for deciding whether to head outside". It reports present conditions, and the listing says every widget in the app uses real-time data and works for any location you name. For comparing AQI across several places, the app has a separate Multi-Location Air Quality widget.